A fenced HTML block in an assistant turn can lack its usual "> Render" toggle in the full hill-climbing report viewer, which the claude-api skill provides for evals of Claude apps. The cause is that the same trace turn (one entry in the saved conversation) also has an `attachments` list. In that situation the attached file is what gets rendered, and the turn's text is displayed as plain source. The runner should attach the output a single time and leave the text alone. This behavior is called the one-slot-per-artifact rule.